**Eligibility list without an API download**

*Hi! We're a small team offering Enterprise Frontier Safeguards through Claude Models on Google Cloud, the Anthropic-managed one, and nobody has time to write a download script this week. Is there a manual way to get hold of the eligibility list?*

Yes: ask your Anthropic account team, who can send you the eligibility list file. That route is open to companies offering Enterprise Frontier Safeguards (EFS) on Claude Models on Google Cloud (Anthropic managed) and on Claude Platform on AWS alike. The other way to get the list is an API download, which has to come from a Claude Platform organization that is approved to offer EFS and has accepted the EFS terms. You can take the file from the account team now and build the download later.